One request equals one page when the Claude Admin API is called with curl. A shell script that exports all members of an Anthropic organization must therefore repeat its call until the pages run out, because `GET /v1/organizations/users?limit=10` delivers a single page and nothing fetches the rest automatically. The mechanism for asking for the following page is cursor pagination, specified in the Admin API reference.